Guessing is how a camping gear retailer's script picks out browser-extension conversations: it keeps cloud sessions that mention a web address, and skips any whose opening resembles a chat already saved. Merchandisers keep finding holes in their competitor research.

Both shortcuts lose data. In the Compliance API (Claude Enterprise), no field on a remote session or a chat identifies it as a Claude in Chrome conversation. A complete export therefore retrieves all remote sessions with `product_surface` `cowork_remote` and all chats, alongside the local sessions marked `claude_in_chrome`.

Resemblance is no reason to discard anything. A chat can continue in a remote session, and each can hold content that the other does not. The script should remove the web-address filter and the similarity check, then store the chat and the remote session as separate records.